**Does `/v1/environments` count as Managed Agents for data terms?**

*I was reviewing a pull request that calls `/v1/environments`, and the author's comment says that route sits outside the Managed Agents data handling terms. That looked off to me.*

The comment is mistaken. Three Claude API endpoints fall under the data handling terms of Claude Managed Agents (beta), and that route is one of them:

* `/v1/agents`
* `/v1/sessions`
* `/v1/environments`

All three share the same terms. They are not eligible for HIPAA, a status that applies to every Managed Agents sub-feature. They are also not eligible for zero data retention (ZDR), with the single exception that self-hosted Managed Agents is eligible under Legacy ZDR. Session transcripts persist until you delete them.